OFAC Recent Actions (`https://ofac.treasury.gov/recent-actions`) is listed among sources without feeds in the reg-feed-watcher source catalog, part of Anthropic's claude-for-legal regulatory-legal plugin. According to the catalog, its RSS feed was retired in January 2025, and email is the supported channel. ENISA (`https://www.enisa.europa.eu/news`) appears in the same list: its RSS was discontinued, and the catalog, whose URLs were verified as of May 2026, records a new subscription mechanism as pending.